A procurement analyst at a Korean manufacturer is drawing up a shortlist of firms that could take over an aging core system, and she wants to know how large one candidate is and how long it has done this kind of work. The firm is LG CNS, the IT services and digital transformation arm of LG Group. Anthropic's customer case study on LG CNS gives it approximately 7,000 employees and $4.2 billion in 2025 revenue. For more than 35 years the company has built and operated mission-critical systems for three kinds of clients: financial institutions, manufacturers and public-sector organizations. Her own sector is on that list. LG CNS's newest offering, a modernization service called LG CNS Build Factory, runs on Claude Code.